Some ways of speeding up a Claude API application are more likely than others to alter what it says. Without an eval, nothing confirms whether a given change did, so a developer choosing among options needs to see the difference in risk. The useful presentation leads with the changes least likely to affect answers and flags those in greatest need of a quality check, while treating every one as unverified. The result is a list of latency options ordered by risk to the answers.